Claude Code in the terminal is available to members whose seat includes Claude Code when a Claude Enterprise organization has the HIPAA configuration applied. Through that configuration, it is covered under the organization's Business Associate Agreement (BAA) with Anthropic when two conditions hold: members sign in with their Claude Enterprise account, and Claude Code connects directly to Anthropic, not through a cloud provider or gateway.